**Q: My understanding is that the Zoom plugin's bot skill builds on Meeting SDK and RTMS, and treats the REST API and webhooks as add-ons. Have I got that straight?**

You have. The `/build-zoom-bot` skill in the partner-built Zoom plugin for Claude, kept in Anthropic's `anthropics/knowledge-work-plugins` repository, routes to Zoom's Meeting SDK and RTMS as the core implementation path for a meeting bot. That is step two of its workflow. Step three brings in the other two pieces "when needed": the REST API for meeting and resource management, and Webhooks for asynchronous events. All four appear among the skill's primary references, as `meeting-sdk`, `rtms`, `rest-api`, and `webhooks`, alongside a fifth called `scribe`.